A ticket-resale marketplace expects heavy traffic to its listing assistant before a concert sale. The developer opens the web console, reads the current limits without trouble, and cannot find a way to ask for more.

In the Claude Console for Claude Platform on AWS, the **Rate limits** page treats those two tasks differently. Viewing limits bypasses IAM action checks, while **Request higher limits** is checked. Three things are involved:

- `aws-external-anthropic:ListAccountRateLimitIncreaseRequests` authorizes seeing the button.
- `aws-external-anthropic:CreateAccountRateLimitIncreaseRequest` authorizes sending a request.
- The button also needs the Admin role in the Claude Console.

An administrator grants both actions with `Resource: "*"`, because they are account-scoped, and the developer signs in with the Admin role. The Developer role is not enough, even with both actions.